**Q: Who actually signed off on the idea of an MCP deprecation policy, and when?**

Two maintainer meetings set the direction for SEP-2596, the Model Context Protocol's Specification Feature Lifecycle and Deprecation Policy. It was agreed at the NYC maintainer meeting on March 31, 2026, then confirmed the next day at the Core Maintainer meeting of April 1, 2026. That second meeting recorded "formal versioning status and SDK deprecation cycle (direction agreed, mechanics TBD)." SEP-2596 itself was created afterwards, on 2026-04-17. The proposal also cited community demand: discussion #2177 asked when SSE removal would happen, and discussion #1980 asked to sunset a backwards-compatibility requirement that had outlived its purpose.